Every test of Priya's commit-message plugin comes back green, yet she can't tell whether her skill wrote those messages or Claude simply managed without it.

A case in `claude plugin eval` (Claude Code v2.1.269 or later) gives a steadier, more useful signal with two graders, which are pass/fail checks. One looks at the result, such as the final message or a produced file. The other looks at the steps Claude took, using `tool_used` or `tool_order`. The pair shows both whether the answer was right and whether the plugin produced it.

Priya keeps her rubric on the final message and adds `graders/skill-fired.md`, using her skill's directory name under `skills/`:

```markdown
---
type: tool_used
tool: Skill
input_match: '"skill"\s*:\s*"(?:[\w-]+:)?commit-writer"'
---
```

It passes when Claude invoked that skill at least once during the run.